A stopwatch function in a greeting-card verse generator is meant to measure the network call without counting the time spent writing log lines. The Go developer has a logger and a timer and must decide which to list first.

Both are Anthropic SDK middleware, and registration order determines execution order. Each middleware wraps the next one, like nested boxes. Listing the developer's own `logging` function first and `timing` second puts the timer on the inside:

```go
option.WithMiddleware(logging, timing)
```

The code then runs in this sequence:

1. Logging "before" code
2. Timing "before" code
3. Timing "after" code
4. Logging "after" code

"Before" code is whatever precedes the `next(req)` call that forwards the request, and "after" code is whatever follows it. The first middleware registered sees the request first and the response last, so both log lines fall outside the timed span.